`message.content` (Python and TypeScript) and `message.Content` (C# and Go) hold the content of a Messages API reply in the Anthropic SDKs. In all four languages the value is a collection of blocks, not one string. The Claude API quickstart confirms that a block is a text block before reading its text, which makes the program's output Claude's answer as text.

```python
for block in message.content:
    if block.type == "text":
        print(block.text)
```

```csharp
foreach (var block in message.Content)
{
    if (block.TryPickText(out var textBlock))
    {
        Console.WriteLine(textBlock.Text);
    }
}
```